**Does the Zoom plugin for Claude say anything about being in two Zoom meetings at the same time?**

Yes. The Zoom plugin is a partner-built Claude plugin for planning, building and debugging Zoom integrations, kept in the GitHub repository anthropics/knowledge-work-plugins. Its meeting-sdk skill includes a reference page titled "Multiple Meetings and Multiple Instances", stored at `partner-built/zoom-plugin/skills/meeting-sdk/references/multiple-meetings.md`. The page takes up what it calls a common forum question: "How do I attend two meeting rooms at the same time?" It states the core constraint of the Zoom Meeting SDK on this point, lists practical options that usually work, and names the details to clarify with the person asking.